When a person rejects a custom tool call in Claude Managed Agents, the client sends a single event and the tool stays unrun. When the person accepts, the same kind of event goes out first, and only then does the client run the tool and send `user.custom_tool_result`. The TypeScript SDK confirmation, where `approved` is the boolean decision, is:

```typescript
await client.beta.sessions.events.send(session.id, {
  events: [{
    type: "user.tool_confirmation",
    tool_use_id: event.id,
    result: approved ? "allow" : "deny",
  }],
});
```

Never answer `allow` to every paused call, and choose `deny` if nobody is watching. This flow applies to `agent.custom_tool_use` events whose `evaluated_permission` is `"ask"`.